**Q: I restart my Slack bot constantly while developing. Does the Claude Cookbook data analyst bot create a new agent and environment every time it boots?**

It doesn't. The Python bot reuses an existing Claude Managed Agents agent and environment, which avoids re-provisioning on every restart. The notebook `data_analyst_agent.ipynb` saves their identifiers to `.env`, and the bot reads them at startup. The agent is referenced by ID plus a version converted to an integer, and the environment by ID alone:

```python
ANALYST_AGENT = {
    "id": os.environ["ANALYST_AGENT_ID"],
    "version": int(os.environ["ANALYST_AGENT_VERSION"]),
}
ANALYST_ENV_ID = os.environ["ANALYST_ENV_ID"]
```

What the bot does create is a session when someone mentions it. The beta call `client.beta.sessions.create` receives the saved values as `environment_id=ANALYST_ENV_ID` and `agent={"type": "agent", **ANALYST_AGENT}`.